**Can I treat the sign-in endpoints and parameters as frozen?** I'm wrapping signing in with Claude in an internal library that we'd rather not revisit for a long time.

**Answer:** Expect to revisit it. Signing in with Claude is a Beta Service, which means prerelease software, and its endpoints, parameters and behavior can all change while the beta lasts. Anthropic also cautions that it might not be suitable for production use, so weigh that before other systems depend on your library.

On the contract side, the service is provided under your agreement with Anthropic, such as the [Commercial Terms of Service](https://www.anthropic.com/legal/commercial-terms), together with the [Service Specific Terms](https://www.anthropic.com/legal/service-specific-terms).